**Q: The URL for triggering Claude Code routines is on api.anthropic.com, so those runs get billed to my Claude Platform account like other API calls, correct?**

They do not. Sessions started through the experimental routine fire endpoint (`POST https://api.anthropic.com/v1/claude_code/routines/{routine_id}/fire`) draw down the same Claude Code subscription usage on claude.ai as interactive sessions. Claude Platform APIs are billed as Claude Platform usage, but this endpoint belongs to the Claude Code product surface.

A routine is a saved prompt, repositories and connectors in Claude Code on the web, and firing it requires a claude.ai account on a Pro, Max, Ultra, Team, or Enterprise plan with Claude Code on the web enabled. A CI job or alert webhook that fires often therefore consumes the subscription usage that interactive Claude Code work also draws on.